**Do a plugin's `reach` and `content_scan` cover its newest upload?**

*I've been treating those fields in the Claude Enterprise Plugins API list as describing the latest version.*

They describe the served version only, the one members are getting. A newer version that isn't served yet is not reflected there. Compare `latest_version_id` with `served_version_id`, and when they differ, call `GET /v1/organizations/plugins/{plugin_id}/versions` to check the newer version as well.

There is a second limit on `reach`, the summary of how far a version reaches on members' machines and beyond. You are reading a stored value, normally worked out when the version was stored and under the rules of that time. For an older version, it can understate the actual reach.